**Q: When I ask Claude to reconcile headcount, isn't "compare these three files" enough? It can surely see they're about the same people.**

A better prompt says how to match the records. In Claude Cowork's headcount reconciliation workflow, you name the three sources, which are the HRIS roster (your HR system, such as Workday), the headcount plan, and payroll in the general ledger (GL), and you add the words "by cost center and employee ID." That phrase tells Claude exactly how the three tables join. Claude Academy's sample prompt puts it this way: "Reconcile March headcount across the Workday roster, the FY26 plan, and payroll in the GL. Match by cost center and employee ID..."